# Letter to a new teammate

Welcome. Your first project, the source cross-checker, runs on Claude Managed Agents (beta) and relies on dynamic workflows, so here is what I wish I had known at the start. We use the Claude API; the `multiagent_20261001` type behind the feature is absent from Amazon Bedrock.

The feature exists for work that splits into many parts. Our agent writes a workflow, meaning a program that runs many agents phase by phase and combines their results. Checking forty sources one after another is slow, whereas a run's agents can work at the same time and may finish sooner.

Read two complete examples before writing anything. "Knowledge wiki with a dynamic workflow", a quickstart on GitHub, has a workflow run turn source documents into a wiki kept in a memory store. "Dreaming with a dynamic workflow", a Claude Cookbook recipe, has a run distill transcripts of past sessions into a memory store.

The choice of model surprised me. Our agent runs `claude-opus-5-6` and lists nothing in `workflows.predefined_agents`, so each workflow defines all its own agents. These *inline agents* use the model of the agent that the session runs, which makes every one of them `claude-opus-5-6`. If you want some checkers on `claude-haiku-5-5`, create them as agents first and put them in that list.

Finally, decide on a session budget before you create a session, because one cannot be added afterward. It caps the session's spend with runs included, and its amount is in cents, so "500" means $5. When the session hits the cap, its runs pause. Raising or removing the budget resumes those runs, except any that an interrupt also paused.